The Safety Cases API is a beta part of the Compliance API on Claude Platform. It exposes Safety Cases, which Anthropic sends to an organization for review, over HTTP. With it, an organization's own tools can do three jobs: list new Safety Cases, read the flagged messages that belong to them, and send the team's response. The API is useful because the deadline is short. A team gets 7 calendar days to notice a Safety Case, investigate it, and respond.